Wei has an API key for the data warehouse, created in Claude's own account there. He wants only the analytics channel in Slack to use it, and he plans to save first and narrow it down afterwards.

That order matters in Claude Tag, which is Claude working in Slack channels on Team and Enterprise plans. The first credential added for a service from the **Claude's connectors** tab is on in every workspace and channel the moment it's saved. For narrower reach, Wei should check where the new connector applies before saving.

To add the key, he goes to **Organization settings > Claude Tag** (`claude.ai/admin-settings/claude-tag`). Under **Claude's access**, he opens the **Claude's connectors** tab and clicks **Add**. He then adds a connector for the warehouse and pastes the key.